**The `created_at` filters on List Sessions**

`created_at[gt]`, `created_at[gte]`, `created_at[lt]` and `created_at[lte]` are optional date-time query parameters on the Claude API's List Sessions endpoint (`GET /v1/sessions`, Managed Agents beta). Each one bounds the results by creation time:

- `created_at[gt]` returns sessions created after the time (exclusive).
- `created_at[gte]` returns sessions created at or after the time (inclusive).
- `created_at[lt]` returns sessions created before the time (exclusive).
- `created_at[lte]` returns sessions created at or before the time (inclusive).

```
GET /v1/sessions?created_at[gte]=2026-03-15T10:00:00Z
```